Leila has written a Claude Code shortcut that other open-source contributors have started asking for. She has explained setup in chat three times and would like one page to point newcomers to, though she is unsure what belongs on it.

According to the command-development skill in the plugin-dev plugin, slash commands should have companion README files, and the skill supplies a template. It opens with the command's name and a brief description of what the command does, followed by ten headings in this order:

```markdown
# Command Name

Brief description of what the command does.

## Installation
## Usage
## Arguments
## Examples
## Configuration
## Requirements
## Troubleshooting
## Contributing
## License
## Support
```

In the template, Arguments marks each argument as required or optional with its default, Examples has a basic and an advanced case, and Support lists an issue tracker, docs and an email address. Leila fills in each heading for her own command.